Lukas, a game developer, keeps a hand-written checklist to track which Claude Code session is handling the inventory UI, the save system, and the tests. Claude Code's agent teams provide this tracking. The feature is experimental, off until `CLAUDE_CODE_EXPERIMENTAL_AGENT_TEAMS=1` is set, and has known limitations around task coordination.

In a team, a lead session creates tasks on a shared task list and teammate sessions work through them. Every task is pending, in progress, or completed. Work gets distributed in two ways: Lukas can tell the lead which task goes to which teammate, or a teammate that has finished one task claims the next unassigned, unblocked task on its own.

The shared list covers only agents that have the Task tools. Agents without them coordinate through messages instead.